Model IDs in Claude SDK examples follow a rule in the CLAUDE.md file of anthropics/anthropic-sdk-typescript: an example uses a current model ID, or the generated constant for one. Bedrock examples have a further requirement. They use an inference-profile model ID, which carries either a `global.` prefix or a regional prefix such as `us.`.